**Tunnel OAuth configuration: the case that calls for it**

**Tunnel OAuth configuration** is a connector setting for Claude Enterprise MCP tunnels that stays off in the standard steps for adding a connector. It comes into play when the MCP server's OAuth authorization server is inside your network or has a source-IP allowlist that blocks Anthropic. If that authorization server has a route on the tunnel and there is no split metadata, setting the Tunnel OAuth configuration replaces the standard steps. If it has no route at all, you set up OAuth sign-in through the tunnel instead.